**Q: One system says `PN-4471-B`, another `4471B`, a third `4471_B`. Should I be worried?**

Those are the same part with different punctuation, and the difference means nothing about the business. The data-consolidate skill in Anthropic's Claude for Manufacturing plugin files this kind of join failure under Class 2, format drift, which its reference describes as the most common class by volume and the least interesting. The skill detects format drift when rungs 1–3 of its normalization ladder, the ordered clean-up steps applied to keys, produce a match. The proposed fix is to apply the punctuation and case normalization, with the normalization shown in the report so that a reader can see how the keys were matched.